Older integrations can carry request headers that were added for the model they first targeted. While porting Messages API code from Claude Opus 4.1, 4.5, 4.6 or 4.7 to `claude-opus-5-6`, go through what each request sends and ask whether Claude Opus 5.6 needs it. The items to look for are beta headers, and the ones the model doesn't need should be removed.